`io.modelcontextprotocol/subscriptionId` is a reserved key in `_meta`, the metadata field of the Model Context Protocol (MCP) 2026-07-28. It lets a client correlate a notification with the subscription request that the notification originates from. The server MUST include it on notifications delivered via a `subscriptions/listen` stream. `subscriptions/listen` is a long-lived request whose response is an open stream of notifications.